**New here: what encrypts an EFS workspace if I skip the key step, and how would I add ours?**

Skipping it is allowed. On Claude Platform, an Enterprise Frontier Safeguards (EFS, beta) workspace without a customer-managed key uses an Anthropic-managed key.

Using your own takes three steps:

1. Create the key in your own key management service.
2. Open the Data retention page in the Claude Console, select **Organization** at the top, and register the key with Anthropic under **Encryption keys**.
3. In the workspace's settings, choose it under **Encryption key** and save.

The key is selectable only after it has been created and registered. Think before the last step, because attaching a key is permanent and turns off some features.